**Q: Zoom Scribe accepted my batch job and then nothing showed up in storage. Where do I start looking?**

Start with the job endpoints and storage access. The Zoom plugin's Scribe troubleshooting guide (anthropics/knowledge-work-plugins) says to check the `/jobs/{jobId}` summary, then `/jobs/{jobId}/files`, and your cloud storage permissions.

It lists four likely causes for a batch job that is accepted but never produces outputs. The S3 URI and its auth may not match. The STS credentials may have expired. The output layout or URI may not match what you expect. And if you rely on callbacks to learn about results, your webhook endpoint may be unreachable.